**Q: The `next_page` value from the Compliance API user_preferences call looks like base64. Can I decode it and build my own tokens to jump ahead?**

Don't. On the Claude Compliance API's beta endpoint `GET /v1/compliance/organizations/{org_uuid}/user_preferences`, which serves Enterprise organizations, the pagination token is opaque. Your client shouldn't parse it or interpret what's inside, since Anthropic may change the format without notice. The supported use is to copy the `next_page` value from one response and pass it unchanged as the `page` query parameter of the following request, which retrieves the next page of results. When `next_page` comes back as `null`, you have reached the last page.